**Having review drafts ready before the season starts**

The evidence for performance reviews should be assembled before review season opens. Claude Cowork can check weekly for a new quarter folder and, on finding one, draft a review for every person on the roster:

```
/schedule Every Monday at 9am, if a new quarter folder exists under Reviews, run /performance-review for everyone in team-roster.md and write each draft to Reviews/<quarter>/<name>.md.
```

That makes a scheduled task that runs the `/performance-review` skill. Besides the `/schedule` command, Scheduled in the Cowork sidebar is another way to set one up.